Henrik keeps several checkouts of one project, made with `git worktree add`, and once edited the wrong one. He wants Claude Code to show the repository and checkout at all times. A status line script, which reads session JSON on stdin and prints to a bar at the bottom, can use two `workspace` fields, and both are conditional.

`workspace.git_worktree` holds the worktree name and appears only when the current directory is inside a linked git worktree. It is absent in the main working tree. `workspace.repo` (`host`, `owner`, `name`) appears only inside a git repository with an `origin` remote configured, so his local-only experiment repository won't provide it.

```bash
jq -r '"\(.workspace.repo.name // "no origin") \(.workspace.git_worktree // "")"'
```

`workspace.git_worktree` is populated for any linked git worktree, unlike the separate `worktree` object, which is present only during a worktree session.